For Friday's retrospective, the lead of a food-truck ordering platform asks how many times the Claude agent's setup has been revised and when. The developer starts digging through chat history for the dates.

The platform already holds the answer. In Claude Managed Agents, an update that changes an agent creates a new immutable version, and the PHP SDK can list them all by agent ID:

```php
foreach ($client->beta->agents->versions->list($agent->id)->pagingEachItem() as $version) {
    echo "Version {$version->version}: {$version->updatedAt->format(DateTimeInterface::ATOM)}\n";
}
```

`versions->list()` sits in the beta namespace, and `pagingEachItem()` lets the `foreach` loop visit every version. Each item carries `version` and `updatedAt`. Calling `format(DateTimeInterface::ATOM)` on `updatedAt` turns it into a printable timestamp, giving one line per revision to paste into the meeting notes.